**I clicked "Allow external sharing" on one of our Claude artifacts. Who actually shares it now, and did I just open up everything else?**

Nothing else opened up. When an Owner of a Claude Team or Enterprise organization selects "Allow external sharing" for a single artifact under Published artifacts in Organization settings > Artifacts, the permission covers that artifact alone. External sharing, the organization-wide setting for link sharing, stays off for every other artifact in the organization.

The next step belongs to the artifact's owner, who can now share it with anyone who has the link. Let that person know the exception is in place so they can send the link out.